Noor, a sales trainer, asks Claude to restyle all 80 slides of her onboarding deck in one go. Partway through, the work stops and she sees "Exceeded maximum execution time".

Google limits a single extension operation to six minutes, and that limit applies to Claude for Google Workspace, the beta sidebar for Google Docs, Sheets, and Slides (Pro, Max, Ultra, Team, and Enterprise plans). A long task can therefore stop partway or show that error. Noor has two options. She can ask Claude to continue, or she can break the request into smaller steps, such as ten slides at a time: "Restyle slides 1 to 10," then the next batch. In a large spreadsheet, the equivalent is one tab at a time.